**Q: None of my rows under Channels say "legacy Claude in Slack" any more, so our Claude Tag migration has no Legacy settings left, right?**

Not necessarily. In the Claude Tag admin settings, the **Slack** row under **Claude's access > Channels** never shows the **legacy Claude in Slack** marker, so a clean **Changes from defaults** column tells you nothing about it.

Open **Claude's access > Channels > Slack** (`claude.ai/admin-settings/claude-tag/channels/slack`), go to the **Advanced** tab, and look at **Claude Tag version**. If it shows **Legacy (disabled)**, which is the retired earlier Claude in Slack app, set it to **New**. The marker is what identifies Legacy workspaces and channels, but the **Slack** page has to be checked by hand.